**Q: What's the `$` in Claude Code mod hooks? Where does it come from?**

It is the mods API, the set of methods a Claude Code mod calls to act. Every hook receives it as its first argument, so the hook gets it directly from its parameter list. Its methods are grouped into namespaces, including `$.ui`, `$.fs`, `$.command`, `$.tool` and `$.http`.

In this JavaScript hook, `$` comes first and the event `e` second, and the hook uses the `$.http` namespace to fetch a ticket:

```javascript
on('tool.call', { tool: 'mcp__my-mod__ticket' }, async ($, e) => {
  const response = await $.http.fetch('https://tickets.example.com/api/' + encodeURIComponent(e.id))
  return { result: response.ok ? response.text : 'Lookup failed with status ' + response.status }
})
```

The same `$` gives you `$.command.register` for adding a slash command and `$.tool.register` for adding a tool.